**The sandbox hides `~/.aws`, so nothing in Claude Code can read my AWS keys now, correct?**

That's a mistaken reading. The credential locations that Claude Code's Bash sandbox hides by default (macOS, Linux, and WSL2, v2.1.341 or later) are hidden from sandboxed shell commands and from nothing else. Claude's Read tool can still open them, and so can unsandboxed retries. A repository you trust can reach them through hooks, MCP servers, and anything else that runs outside the sandbox. To block the Read tool, add a permission deny rule for the location:

```
Read(~/.aws/**)
```

Keep in mind too that some Claude Desktop sessions leave the default-hidden locations readable even to sandboxed commands.